At the end of every task, Priyanka, a backend engineer, types out the same request to Claude Code: commit this work, push it, and open a pull request. She keeps the wording in a notes file and pastes it in several times a day.

The `commit-commands` plugin covers this routine. It comes from Anthropic's official plugin marketplace, `claude-plugins-official`, and adds Claude Code commands for committing, pushing, and opening pull requests. In a terminal session she can open its details, review it, and pick an install scope with:

```text
/plugin install commit-commands
```

After installation, typing `/` shows the plugin's skills under its name, in the form `/<plugin>:<skill>`. For this plugin, `/commit-commands:commit` appears in the list, which confirms that the install worked.